Amara administers identity at a design agency. A colleague asks her to "create an app" in the identity provider so that designers can sign in to the company's Claude gateway, and she needs to know what kind of app and what to hand back.

Claude Desktop on 3P expects a desktop app registration that is a public client using PKCE. Its OAuth client ID goes into `clientId`, the one required attribute of the `inferenceGatewayOidc` object, as a string:

```json
{
  "clientId": "<client-id>",
  "issuer": "https://idp.example.com"
}
```

Amara must also register the redirect URI that belongs to the chosen `inferenceGatewayOidcAuthFlow`. For the default `browser` flow it is `http://127.0.0.1:<port>/callback`, or `http://127.0.0.1/callback` for Entra. Both keys are deprecated in favor of `inferenceIdpOidc` and `inferenceIdpAuthFlow`, but they keep working.